**Continuing a Claude response that stopped at a limit (Ruby)**

When a Claude API response halts because it reached a limit, a Ruby application can continue it. Two steps are needed: send the beta value `resumption-2026-10-08`, and turn on `resumption`. To control the length of time that the server spends working on a request, set `server_timeout_minutes`. Support for both came to the Anthropic Ruby SDK on 2026-12-22, in release 2.25.0.